Total search time across several workplace tools should come out close to the time taken by the slowest one alone, rather than all of their times added together. Reaching that target depends on running the per-tool searches in parallel every time and never one after another. Claude receives this instruction under the heading "Parallel Execution" in `search-strategy`, a skill of the enterprise-search plugin in the anthropics/knowledge-work-plugins repository on GitHub.